If plugins from a synced marketplace seem to be missing in a Claude Team or Enterprise organization, a failed sync is one thing to check. An Owner opens **Marketplaces** in **Organization settings** and selects the marketplace, whose page reports when a sync failed and why. In cases where the failed sync skipped any plugins, the page also carries a link labeled **View affected items**.